**The client assertion sent by a registered deployment**

A client assertion comes into play when an authorization server requires a client for the workload authorization grants of a self-hosted Claude Managed Agents deployment. Its `aud` is the authorization server's issuer URL, and its `exp` is 150 seconds after its `iat`. The administrator registers the client with `private_key_jwt` under the deployment's key set, picks an ID other than the deployment's issuer URL, allows only this grant type, and accepts each `jti` once.